**My 5-hour usage in Claude for Government is at 100% but my weekly is only half used. Why can't I send anything?**

Filling either window is enough to stop you. Claude for Government measures your personal usage in a 5-hour window and a 7-day window, and when one of them reaches 100%, your Claude access pauses until that particular window resets. Room left in the weekly window doesn't override a full 5-hour window, and the reverse is also true.

During the pause you can still sign in and browse the web portal, but new messages can't be sent. The **Usage** tab carries a dot for as long as a limit is full.